**Incident review: the half-written configuration file**

*Summary.* An internal agent, built as a manual streaming loop on the Anthropic Python SDK with `model="claude-opus-5-6"`, overwrote a configuration file with partial contents.

*Setup.* The agent's `write_file` tool had `"eager_input_streaming": True` so that big inputs streamed during generation. That setting also removes the server's validation of the input and leaves checking to the application. The loop did none and ran every tool call it found:

```python
for block in response.content:
    if block.type == "tool_use":
        run_tool(block.name, block.input)  # run_tool is the agent's dispatcher
```

*Cause.* The response ended with `stop_reason == "max_tokens"` partway through `contents`. The Python SDK parsed the truncated input into a valid partial object, so nothing raised and the write went ahead.

*Related exposure.* A turn with `stop_reason == "refusal"` can also stop a `tool_use` block mid-input. The same code would have executed that fragment.

*Fix.* The presence of a `tool_use` block is no longer treated as permission to run it. After handling `pause_turn` and `schema_enforcement_failed`, the loop applies these gates:

```python
tool_uses = [b for b in response.content if b.type == "tool_use"]
if response.stop_reason in ("end_turn", "refusal") or not tool_uses:
    break
if response.stop_reason == "max_tokens":
    raise RuntimeError("tool input truncated; retry with a higher max_tokens")
if response.stop_reason != "tool_use":
    raise RuntimeError(f"stopped early: {response.stop_reason}")
```

A finished turn, a refusal or a text-only answer ends the loop with nothing executed. A truncated call raises, and the remedy is a retry with a larger `max_tokens`. Tools run only on `tool_use`, any reason the loop doesn't recognize counts as an early stop, and each input is validated before its tool is called.